A developer at a podcast-transcription startup writes a script that emails whoever sent a message that Anthropic flagged. The address comes back empty every time. Also, the one account named belongs to the founder, whose personal key powers a demo that several colleagues use.

Both results follow from how the Safety Cases API (beta, part of the Compliance API) reports senders on Claude Platform. A message sent with a personal key or a user's sign-in has a `user_actor` in its `actor` field, carrying `user_id` and `email_address`.

The `email_address` is always `null` in an organization that has no parent organization, and it can be `null` in other organizations too. The script can work from `user_id` instead. A `user_actor` identifies the account, which says nothing certain about who wrote the prompt. To find the actual author, the startup checks its own logs of message IDs.